**`zoom_sdk` init and SDK JWT authentication**

The `zoom_sdk` level init, which initializes the SDK wrapper, is the first step in the Electron Meeting SDK lifecycle recommended by the Zoom plugin for Claude. Authentication comes second: the app presents an SDK JWT (JSON Web Token) through the auth service. A different service, the meeting service, handles joining or starting a meeting, and that happens later, at step four of seven, once meeting parameters and settings controllers have been configured.